**I want staff to use skills in Claude, but only ones we hand out. Which settings?**

That is the "Admin curated" governance posture: admins provision skills and plugins, and users consume them. Users cannot create personal skills, and both peer-to-peer and peer-to-org sharing are disabled, so skills and plugins come from admins only. The policy settings live in Organization settings > Plugins & skills (Policy tab). Set them like this:

- Skills: On
- User-created skills: Off
- Skill sharing: Off
- Publishing: Off

Leave Skills itself On. The restriction comes from the other three settings, which stop users from building their own skills, handing them to teammates and publishing to the org library.